Path C of the Common Room plugin's roi-attribution skill is the correlation view. It places opportunity outcomes by month beside rep activity by month, the latter queried as `records` by `["month"]` with the sourced `repMetrics`, and carries the label "correlation, not attribution". Because the activity counts include failed and in-progress sends, Claude calls them attempts rather than successful actions. A CRM lead-source field may appear as the customer's own channel label, never as Common Room attribution. Claude also offers path A, the action-first domain match, on the top play.